Searching for a service in Claude's catalog of outside apps sometimes turns up nothing. That result doesn't rule the service out. What decides the matter is whether the user has its server URL: with that URL, the service can be connected to Claude even though it's unlisted. In Claude's terms, this is adding a connector that isn't in the Connectors directory.